**We're thinking about managing Local Falcon campaigns from inside Claude. What campaign controls does the plugin actually expose?**

The Local Falcon plugin's listing in the Claude marketplace names five tools for acting on campaigns and two for campaign reports:

```
createLocalFalconCampaign
runLocalFalconCampaign
pauseLocalFalconCampaign
resumeLocalFalconCampaign
reactivateLocalFalconCampaign
listLocalFalconCampaignReports
getLocalFalconCampaignReport
```

Going by the names, Claude can create, run, pause, resume and reactivate a campaign. Resume and reactivate are two separate tools, `resumeLocalFalconCampaign` and `reactivateLocalFalconCampaign`. For results, `listLocalFalconCampaignReports` is the list tool and `getLocalFalconCampaignReport` is the get tool. Campaign management is one of the five areas that the listing says the plugin's 37 tools span.